A temporary cloud workstation was handy for running Terraform once, and a developer at a pet boarding network is ready to shut it down now that the bucket Anthropic writes to exists. She has saved the `.tf` file and nothing else.

More has to survive. The Terraform file for Enterprise Frontier Safeguards (EFS, in beta) customer-owned storage, the Amazon S3 bucket holding a workspace's Sealed Safety Data, has no backend block, so Terraform keeps its state in the folder where it ran. The whole folder must be kept, including:

- `terraform.tfstate`
- `.terraform/`
- `.terraform.lock.hcl`

Losing the state means the next apply fails at the bucket, and it keeps failing until the state is restored or `terraform import` is run for the resources. She copies the entire folder somewhere lasting before ending the session.